# Look-alike states that the claude-for-manufacturing NCR contract keeps apart

Version 4 of the nonconformance report (NCR) contract in the claude-for-manufacturing plugin, passed from `ncr-writeup` to `root-cause-capa`, gives separate encodings to several states that could be mistaken for one another.

**Unverified against empty.** A containment entry records parts at one location. `checked: false` says the location has not been verified, which is different from `qty: 0`. By the contract's account, a location nobody has walked yet is the most dangerous kind of entry and must not read as clear.

**No history against first occurrence.** `no_searchable_history` is deliberately a different `recurrence` value from `first_occurrence`. Citing `absent-is-not-zero.md`, the contract notes that silence reads as "no recurrence," a much stronger claim than the evidence supports. The same value covers prior NCRs that lack CAPA (corrective and preventive action) records. In that case `prior_ncrs_found` is above zero, and the report says both that earlier NCRs exist and that nobody can judge whether a fix held.

**Unchecked against "no escape".** An escape means parts at or past a customer. When customer locations are unverified and the parts plausibly shipped, `escape_occurred` stays false, `escape_possible` is true and `escape_detected_at` stays null. The NCR then carries a named shipment check and a conditional notification draft, which states that it goes out only if the check finds parts shipped. A contractual clock can otherwise run out unnoticed while the report is silent.

**Opinion against measurement.** A finding such as "surface looks wrong" is captured as observed and flagged with `is_subjective`, because no measurable requirement was cited. `root-cause-capa` cannot run a computed pattern check on such a finding and needs to know that before it tries.